# Troubleshooting a Zoom Meeting SDK App on Windows: The Diagnostic Order

Anthropic's knowledge-work-plugins repository on GitHub contains a Zoom plugin for Claude, under `partner-built/zoom-plugin`, and that plugin includes a troubleshooting checklist for the Zoom Meeting SDK on Windows. The checklist begins by dividing problems into two kinds. Build issues are problems during compilation, which appear as Visual Studio errors. Runtime issues are problems when the executable runs, such as authentication or joining a meeting.

Diagnosis then follows four questions in a fixed order. Does the code compile? Does authentication succeed? Does the meeting join succeed? Does video capture work? The first question answered with "no" identifies the part of the checklist to read, and an app that passes all four is working.

Authentication, the second stage, can fail in two ways. In the first, the callback `onAuthenticationReturn()` never fires, "Still waiting..." messages keep printing, and the app eventually reports "ERROR: Authentication timeout after 30 seconds". The checklist states that 99% of the time this is caused by a missing Windows message loop, not by a problem with the JWT (JSON Web Token) used to authenticate.

In the second, the callback does fire but carries a non-success code, and some of those codes point away from the token. Code 4, `AUTHRET_NETWORKISSUE`, is a network connection problem, and the checklist directs attention to the firewall, proxy settings and internet connection. Code 16, `AUTHRET_CLIENT_INCOMPATIBLE`, means that the SDK version is incompatible with the Zoom service, and the listed solution is to update the SDK to the latest version.